**Decision guide: `discovery` or `inline` keys for a SPIRE federation issuer**

For Workload Identity Federation with the Claude API, Anthropic validates a SPIRE-issued JWT-SVID (the signed JWT that carries a workload's SPIFFE identity) with the trust domain's signing keys, published as a JSON Web Key Set (JWKS). How Anthropic obtains those keys depends on the `jwks` setting of the federation issuer.

*The SPIRE OIDC Discovery Provider has a public URL.* Use `"jwks": {"type": "discovery"}` and put that URL in `issuer_url`. Anthropic fetches `/.well-known/openid-configuration` from it and follows `jwks_uri` to the keys.

*The provider cannot be reached from the public internet.* Retrieve the key set yourself:

```bash
curl https://oidc-discovery.prod.example.com/keys
```

Register the issuer with `"jwks": {"type": "inline", "keys": [...]}`, filling in the contents of the `keys` array that came back. The `issuer_url` now serves only as a value to compare with the token's `iss` claim, and Anthropic never tries to connect to it.

*What inline mode costs.* By default SPIRE replaces its JWT signing keys on the same schedule as the CA (`ca_ttl`, 24 hours), and each rotation obliges you to edit the inline set. A new key has to be added before workloads begin presenting it. A superseded key has to be removed once the tokens it signed have expired, because a stale key left in the set stays trusted indefinitely.

*Inline mode with automation.* A SPIRE Server BundlePublisher plugin (`aws_s3`, `gcp_cloudstorage` or `k8s_configmap`) configured with `format = "jwks"` pushes the signing keys to external storage at every rotation. From there, you update the issuer's inline keys through the Admin API, and no public discovery endpoint is exposed.